**Q: A colleague told me that Anthropic's dcf-model skill wants each input's citation attached the moment the number goes in, rather than in a cleanup pass at the end. Did she get that right?**

She did. The `dcf-model` skill in the financial-services repository tells Claude to add a cell comment as each hardcoded value is created in the Discounted Cash Flow model. The comment follows this format:

```
Source: [System/Document], [Date], [Reference], [URL if applicable]
```

Every blue input, the skill's term here for those input cells, needs its comment before work moves on to the next part of the model. Deferring comments to the end is not allowed, and neither is writing "TODO: add source" in place of a citation.